**Design note: identity and model limits for approved CVP users on a cloud provider**

*Context.* An organization approved for the Cyber Verification Program (CVP) is moving from Claude Enterprise to Claude Desktop on 3P (Claude Desktop on a cloud provider). Its developers also use the Claude Code CLI.

*Approval.* CVP requires one application per Claude organization. Adding a cloud account to an approved organization needs no new application. The admin links the account to that same Anthropic organization in the Verification Portal and turns on the organization's access tier for the new account.

*Authentication.* The program's security requirements constrain this choice, so they are checked before it is made. Each approved user has to sign in as themselves, which rules out a shared identity. Long-lived cloud credentials are not permitted; for Defense Access, the program's article sets out when that rule applies.

*Model selection in the Claude Code CLI.* The admin sets `availableModels` in managed settings to control which models users can pick, and adds `enforceAvailableModels` so that the Default option is covered too. On a cloud provider, managed settings reach the CLI by file, by OS policy, or through a Claude apps gateway.

*Enforcement.* The Claude Code list and the Claude Desktop on 3P list set only what those apps let users pick. Sessions authenticate against the cloud provider and fall under its access policies, so hard limits are set there. Offboarding follows from this: removing someone from the console leaves their provider access in place, and the procedure must also end that access at the provider.